**Timeline of one webhook delivery in the Daytona quickstart**

The Daytona demo in anthropics/claude-quickstarts turns Anthropic's `session.status_run_started` webhook into running sandboxes. One delivery passes through these stages.

**Arrival.** The request reaches `POST /`, the only route of the FastAPI app `daytona_webhook.py`. The body is capped at 1 MiB, and the signature is checked with `client.beta.webhooks.unwrap()`.

**Drain.** The app empties the self-hosted environment's work queue with `client.beta.environments.work.poller(drain=True, auto_stop=False)`. An item whose environment or ID shape is wrong is skipped.

**Sandbox.** If a started sandbox already carries the session ID as its label, it is reused. Otherwise the app creates a Daytona sandbox for the claimed session, uploads `sandbox_runner.py` and starts it.

**Install.** In a fresh sandbox, the app's `_spawn()` function runs `pip install`, which delays the runner by 10 to 15 seconds. Both commands that `_spawn()` runs there are constants, so no webhook or work-item data is interpolated into a shell command.

**Run.** `sandbox_runner.py`, an identical copy of the runner in the `modal/` demo, decodes the sessions token from `ANTHROPIC_WORK_SECRET`, builds its client with that token and calls `handle_item()`. It writes its log to `/tmp/runner.log` inside the sandbox.

**Retries.** The app deduplicates deliveries on the event ID in its process memory and tracks "in flight" apart from "handled". A retry that arrives during the drain gets a 503. If the delivery raised an error, its retry is processed from scratch.